**Q: An older tutorial told me to use MCP roots for telling a server which directories to work with. Still the right approach for a new project?**

No. Roots, a client feature of the Model Context Protocol (MCP), is deprecated as of protocol version `2026-07-28`. New implementations should pass directories or files in one of three other ways: through tool parameters, through resource URIs, or through server configuration.

For instance, a tool that operates on a project folder can take that folder as one of its parameters, or the folder can be set in the server's configuration. Two other features are deprecated as of the same version: sampling, also a client feature, and protocol logging, a server feature.